To draw on lessons from earlier deals, the coordinator agent in the Deal Desk workshop reads entries from a memory store. Deal Desk is the Claude Managed Agents sample app in Anthropic's cwc-workshops repository on GitHub, where the coordinator delegates M&A research to four sub-agents in parallel and emits a graded investment thesis. The workshop supplies those memory entries among its shared assets in `seed/`, and the README states that "All companies and financials are fictitious." One of the entries covers an invented variable-frequency drive OEM called Keswick Drives and is stored at `production-ready-agent/seed/memories/keswick.md`.